**p90 and worst-case cost per run: orchestrator vs. Claude Fable 5 solo?**

Anthropic measured this on 10 selected BrowseComp browsing problems that represent routine work with a long cost tail, meaning a few runs get very expensive. The delegated setup was a Claude Fable 5 orchestrator handing work to one Claude Sonnet 5 worker.

| Per run | Delegated | Claude Fable 5 alone |
| --- | --- | --- |
| 90th percentile | $12 USD | $33 USD |
| Most expensive | $42 USD | $84 USD |

At the 90th percentile, delegation cost about a third as much, a bigger saving than the roughly half it cost on average. The $84 USD solo run also got the answer wrong. Delegated figures carry a measurement band of about 20%.